Where a bearer token (an Amazon Bedrock API key) for Claude in Amazon Bedrock comes from depends partly on its type. For a long-term token, go to the Amazon Bedrock console. For a short-term token, which lasts up to 12 hours, the console works too, and there is an extra option: generating it with one of AWS's token generator libraries.